Amina, who builds internal tools for a bicycle maker, pasted the warranty terms straight into her user message as ordinary text. The answers read well, but the response gives her nothing structured that points back to the terms.

To make plain text citable with the Claude API's citations feature, she must pass it as a `document` content block and enable citations on that block. In Python it looks like this:

```python
title = "Warranty Terms"
body = "Frames are covered for five years. Tyres are not covered."
document = {
    "type": "document",
    "source": {"type": "text", "media_type": "text/plain", "data": body},
    "title": title,
    "citations": {"enabled": True},
}
```

The raw text goes in `data` inside `source`, whose `type` is `"text"` and whose `media_type` is `"text/plain"`. The block goes into a user message's `content` list. Citations are supported on all current Claude models, and each returned citation names its document in `document_title`.